A translation agency writes its runbook with one instruction for every tool: "set the limit to 10 to get a sample of our Anthropic members." The step gives a short list in the terminal and a very long one in the agency's Python notebook.

Both results are correct, because the limit means different things in different clients of the Admin API, Claude Platform's interface for managing an organization.

In the Python SDK, `client.beta.organization.users.list(limit=10)` sets the page size. The returned iterator keeps requesting pages, so a loop over it reaches every member.

With curl, `GET /v1/organizations/users?limit=10` returns one page per request, and further pages require cursor pagination.

In the `ant` CLI, `ant beta:organization:users list --limit 10` caps the results. That capping applies to the member, invite, workspace, workspace-member and API-key lists.

The runbook needs separate wording per client, and the Python step must leave its loop after ten members.